**`claude -p --resume` and `claude -p --continue`: starting permission mode**

These two commands resume a saved Claude Code session non-interactively:

```
claude -p --resume
claude -p --continue
```

When Claude Code loads the conversation from its transcript this way, the run starts in the permission mode that a new `claude -p` run would start in, regardless of the mode the session ended in. Plan mode is the single exception. A session that ended in `plan` resumes in plan mode if specific conditions hold, one of which is passing `--permission-prompt-tool`. That restoration requires Claude Code v2.1.246 or later.